**Worked example: answering "What time is it?" with a Claude tool function in Python**

A user of a Claude-based chat application types "What time is it?" The answer requires real-time information, so Claude would call the application's date/time tool. That tool is a tool function: a plain Python function that is executed when Claude determines it needs extra information to complete a task.

The Claude Academy course on Claude with Google Cloud's Vertex AI implements it like this:

```python
from datetime import datetime

def get_current_datetime(date_format="%Y-%m-%d %H:%M:%S"):
    if not date_format:
        raise ValueError("date_format cannot be empty")
    return datetime.now().strftime(date_format)
```

The single parameter, `date_format`, is a format string that decides how the result appears. Suppose the clock reads 14:30:45 on March 15, 2024. The function then behaves as follows:

| Call | Result |
|---|---|
| `get_current_datetime()` | "2024-03-15 14:30:45" |
| `get_current_datetime("%H:%M")` | "14:30" |
| `get_current_datetime("%B %d, %Y")` | "March 15, 2024" |
| `get_current_datetime("")` | Raises `ValueError("date_format cannot be empty")` |

The first row uses the default format, `"%Y-%m-%d %H:%M:%S"`, which returns the date and the time together. The second row fits the user's question most closely, since `"%H:%M"` returns just the time. A question about today's date would be served by the third row, where `"%B %d, %Y"` spells out the month name. The last row shows the validation path, in which an empty string triggers the error before `strftime` is reached.